A marketer who wants a personalized landing page for a campaign or a target account, or who needs web pages built and updated to match a brand, can find both tasks described in the Claude marketplace. They are among the capabilities listed for Ploy, an AI marketing platform used in Claude. According to that listing, on-brand pages and personalized landing pages are both things a user can produce with Ploy.